**How do I know how long to back off when the Plugins API throttles me, and which limit I tripped?**

The response headers cover both. A request over a limit in the Claude Enterprise Plugins API returns `429 Too Many Requests` with a `retry-after` header, whose value is the number of seconds to wait.

Responses also include `anthropic-ratelimit-requests-*` headers describing the limit that applies. On marketplace validation, they describe its 10-per-minute limit. On a `429`, they describe whichever limit refused the request. That distinction matters for validation, which also counts toward the 300-per-minute read limit: a refused validation's headers reflect the one that actually blocked it. Wait the `retry-after` seconds, then send the request again.